A craft brewery's batch-tracking agents run on self-hosted Claude Managed Agents with Docker Compose. The person who set it up gave the stack its own project name and added an extra file, `docker-compose.egress.yml`. A colleague now has to restore a database backup, and the restore commands are plain `docker compose` lines that mention neither detail.

Both details go into environment variables in the terminal used for the whole restore. A stack with extra Compose files lists every file in `COMPOSE_FILE`, not only the extras. That includes `docker-compose.yml` and any `docker-compose.override.yml`:

```bash
export COMPOSE_FILE=docker-compose.yml:docker-compose.egress.yml
```

If the brewery also had a `docker-compose.override.yml`, it would be added to that list. The custom project name is exported as `COMPOSE_PROJECT_NAME`. Every `docker compose` command in the restore then runs from this same terminal.